A newsroom's publishing tools team is midway through a cleanup of old code, and its lead would like to see how much Claude Code is deleting as well as writing, alongside how often people open it.

Each record in the Claude Code Analytics API has a `core_metrics` object with both. `num_sessions` counts the distinct Claude Code sessions the actor initiated. `lines_of_code` has two totals across all files: `added` and `removed`, the lines Claude Code added and removed.

```json
"core_metrics": {
  "num_sessions": 5,
  "lines_of_code": {
    "added": 1543,
    "removed": 892
  }
}
```

Here the actor started 5 sessions, in which Claude Code added 1543 lines and removed 892. The lead can chart `removed` next to `added` day by day, after adding up each actor's records for the date. Requests go to `/v1/organizations/usage_report/claude_code` with Admin API credentials.